**Service account endpoints in the Claude API: authentication**

The service account endpoints under `/v1/organizations/service_accounts` in the Claude API beta reference all have the same authentication rule. Each one requires an OAuth access token with the `org:admin` scope, and Admin API keys are not accepted. There are two ways to get a suitable token: from a workload identity federation rule, or from this command:

```
ant auth login --scope org:admin
```

The rule covers creating, listing, getting, updating and archiving service accounts, as well as adding, listing and removing their workspaces.